# Troubleshooting: missing or unexpected messages from `query()` in the Claude Agent SDK

In the Claude Agent SDK for Python and TypeScript, `query()` runs the agent loop and yields its messages as a stream. Four symptoms trace back to assumptions about the order and presence of those messages.

**The first message is not `init`.**
Code that reads session metadata from the first item assumes that the `SystemMessage` with subtype `"init"` leads the stream. If a `SessionStart` or `Setup` hook runs while the session starts, the lifecycle messages of that hook come ahead of it. Identify the `init` message by its subtype, not by its position.

**No text deltas arrive.**
Raw API streaming events, such as text deltas and tool input chunks, are delivered in `StreamEvent` messages, and the SDK emits those only with partial messages turned on. Set `include_partial_messages` in Python or `includePartialMessages` in TypeScript.

**A `prompt_suggestion` event never shows up.**
Check whether the loop exits on `ResultMessage`. That message ends the agent loop, but a small number of system events can still trail it. Remove the early exit and iterate until the stream finishes.

**The program crashes after the result was already handled.**
A single-shot `query()` first yields an error result and then raises an exception in Python or throws in TypeScript. Put the message loop inside `try`/`except` or `try`/`catch`. By the time the handler runs for this kind of failure, the result branches in the loop have already executed.

**The program fails with no result at all.**
Connection failures and process failures produce no `ResultMessage`. The exception is the only report of them, so error logging that depends on the result message alone misses these cases.